**Unrecognized data in the anthropic-sdk-rust CLAUDE.md**

CLAUDE.md, the contributor guide of Anthropic's anthropic-sdk-rust repository, says a client library never fails on data that its version doesn't recognize. The API adds enum members, union variants and fields, and a new one has to flow through the user's process. Code handles the cases it knows and passes the rest through untouched, above all in streaming and middleware code, where a failure tears down the caller's response. One exception applies: a permission or security decision treats an unrecognized value as a denial.